On the way back from `auth.claude.com`, the browser must bring along the cookie that connects it to the stored `state`, `nonce` and PKCE code verifier. Meeting that need does not force you to loosen a `Strict` session cookie, since a separate cookie can do the job. Whichever cookie plays this role in Sign in with Claude (Claude Platform, beta) needs the attribute `SameSite=Lax`.